An amateur astronomy app tells Claude when clouds roll in, so that the assistant stops recommending faint targets. Its developer runs quick chats on Claude Haiku 5.5 and longer planning sessions on Claude Sonnet 5, and has been hunting for an opt-in flag that would let one weather note work on both.

No flag is involved. A mid-conversation system message, meaning a `role: "system"` entry placed in the Claude API's `messages[]` after the chat has begun, needs no beta header on a supported model and platform. On Claude Haiku 5.5 the app appends it after the user's latest message:

```json
{"role": "system", "content": "Cloud cover has increased. Suggest only bright targets."}
```

Claude Sonnet 5 does not support such messages. For those sessions the instruction goes in top-level `system`. That edit changes the prefix ahead of the history, so with prompt caching the earlier turns are re-processed uncached.